**The ElevenLabs plugin for Claude: an introduction**

ElevenLabs has a listing in the Claude marketplace, at claude.com/marketplace/plugins/elevenlabs, with the tagline "Manage your ElevenAgents voice agents in your chat." The plugin connects Claude to a user's ElevenLabs workspace so that the user can build with ElevenAgents without leaving the chat. To get started, the user signs in with ElevenLabs.

ElevenAgents, as the listing describes it, is a way to create natural-sounding AI voice and chat agents. The user describes what they want, and the agent is created from that description. The listing names five kinds of work for these agents:

- customer support
- phone answering
- appointment scheduling
- billing questions
- lead qualification

An agent can be changed after it has been created. From the conversation with Claude, a user can update four things about it: its prompts, its voices, its languages and its first messages.

The plugin also covers work across several agents. A user can compare configurations to see how agents are set up, and can duplicate the best performers. For deployment, the user can get shareable widget links.

These abilities place several stages of an agent's life in one chat. Creation starts from a description, editing covers prompts, voices, languages and first messages, and comparison and duplication apply once there is more than one configuration to look at. A shareable widget link then serves to deploy the result. Each of these stages depends on the connection to the ElevenLabs workspace, which begins with the ElevenLabs sign-in.